Austin Ray, Staff Software Engineer at Ramp, said on Office Hours with Boris Cherny that Ramp changes what its reviewers look for over time. His reasoning was that as models get smarter, they stop making certain classes of mistakes. Once that happens, in his view, it is no longer worth spending reviewer tokens on checking for those mistakes.